Three or four colleagues sometimes want Claude's help on one shared task in Slack, and creating a whole channel for it would be more than they need. They can use a direct message among several people, which Slack calls a group DM, with Claude included as a member. The product that lets Claude work in that conversation is Claude Tag.